`response.stopReason()` on a `BetaMessage` supplies the condition for a manual tool-use loop in the Anthropic Java SDK's beta API. The expression below is true while the stop reason equals `BetaStopReason.TOOL_USE` and false otherwise, including when no stop reason is present. A `while` statement is used because Claude, here `Model.CLAUDE_OPUS_5_6`, can ask for more tools after it gets tool results. Each pass gathers the tool calls by flattening `contentBlock.toolUse()` over the content.

```java
// createParamsBuilder was set up with .model(Model.CLAUDE_OPUS_5_6) and tools
BetaMessage response = client.beta().messages().create(createParamsBuilder.build());

while (response.stopReason().map(BetaStopReason.TOOL_USE::equals).orElse(false)) {
    List<BetaToolUseBlock> calls = response.content().stream()
        .flatMap(contentBlock -> contentBlock.toolUse().stream())
        .toList();
    // Run the calls and add the response and results to createParamsBuilder.
    response = client.beta().messages().create(createParamsBuilder.build());
}
```